**Q: I keep hitting my Claude Code limit early in the day. I leave Opus on for everything, even one-line fixes. Does the model really matter that much?**

It matters a lot. Opus costs several times more per turn than Sonnet in Claude Code, and Sonnet costs more than Haiku. Spending Opus on routine work is the fastest way to drain a daily limit. Match the model to the job instead: keep Opus for most coding, such as features, debugging, refactors, and architecture calls, use Sonnet for lighter and well-scoped tasks, and give Haiku quick mechanical work like renames or boilerplate. The `/model` command switches models and shows the exact versions your account has, which change over time.